**Vertiso Memory: a memory layer for AI agents**

Vertiso Memory is a plugin in the Claude marketplace on claude.com. Its listing calls it a portable, user-owned memory layer for AI agents and gives it the tagline "Portable, durable memory for every AI agent you use."

The problem it addresses is an assistant that begins every new conversation from scratch. According to the listing, a user connects Vertiso Memory once, and the assistant can then capture and recall four kinds of material: durable facts, decisions, preferences and project context. The listing says that this holds across every tool the user works with.

An assistant reaches the memory through tools that Vertiso Memory exposes over MCP, the protocol by which a client application calls the tools on a server. The listing describes the toolset as small and composable, and it explains four of the tools:

- `remember` captures a durable fact.
- `recall` runs a hybrid search and returns synthesized answers.
- `search` is a ranked hybrid record lookup.
- `get_memory` inspects specific memories.

Of these four, one puts information in and three bring it back out in different forms.

The plugin is not limited to a single client. The listing states that Vertiso Memory works with any MCP client that is capable of OAuth, the authorization method used for sign-in. The user adds the server URL, and both client registration and sign-in take place in the browser. There is no API key to paste.